**The "[Text from file ...]" entries in my cloud session transcripts stop mid-sentence. Can the Claude Compliance API give me more of each one?**

Yes. These entries hold connector text that Claude passed through a file, which happens in some organizations, and they sit at the end of a `tool_result` block. By default each is truncated to 10,000 bytes. Add `tool_result_max_bytes=-1` to the remote session messages request to get more:

```bash
curl --fail-with-body -sS -G \
  "https://api.anthropic.com/v1/compliance/apps/sessions/remote/cse_01WpQrStUvXyZaBcDeFgHjK6/messages" \
  -H "x-api-key: $ANTHROPIC_COMPLIANCE_ACCESS_KEY" \
  -H "anthropic-version: 2026-10-21" \
  --data-urlencode "tool_result_max_bytes=-1"
```

Chat messages in the Compliance API use a different unit and name: their default is 10,000 characters, and the parameter is `tool_result_max_chars`. Remote session transcripts are available only to Claude Enterprise organizations.